**Short notes from my agent show up in the app, but its longer mid-task explanations vanish. Is my stream dropping events?**

The stream may be fine. In Claude Managed Agents (beta), on some models, such as Claude Opus 5.5, longer text that the agent writes between tool calls might not reach your client. In place of an `agent.message` event, you get an `agent.thinking` event, and that event has no text to display.

Log the event types that you receive, and look for `agent.thinking` where you expected a message. If your app shows these progress updates to users, the fix is in the prompt: tell the agent to keep each update to a short sentence. Check this behavior whenever you prepare an agent for a new model.